**Our build machine has tight outbound rules, so cosign can't finish checking the Claude Enterprise MCP tunnel release. It stops at `tuf refresh failed`. It's a network thing, so can I skip verification and install?**

No. An MCP tunnel chart or image that fails release verification shouldn't be installed or run, whatever the error is. This one has two fixes. You can allow the machine to connect to `tuf-repo-cdn.sigstore.dev`, or you can run the cosign verification from another machine. If changing the outbound rules on the build machine will take a while, the second option avoids the wait. Install the chart or run the image only when it passes verification.